**Typed tool data in a Claude Code mod's hooks**

Inside a hook of a Claude Code mod (use v2.1.287 or later), the event `e` can hold a tool call's name and arguments. Testing `e.tool === 'Bash'` narrows `e`, because the built-in tools' inputs and results are declared in `claude-code-tools/index.d.ts`. Tools that come from MCP servers in the session have their inputs declared separately, and that declaration is refreshed when the mod hot-reloads with a server connected. The file for them is `claude-code-mcp/index.d.ts`. Both live in the mod's `.claude-plugin/types/` directory.